**Briefing: the Ableton Knowledge plugin for Claude**

*What it is.* Ableton Knowledge is a plugin in the Claude marketplace, listed under the tagline "Ask Claude about Ableton products." With it, a user can put questions to Claude about seven products: Ableton Live, Push, Move, Note, Cloud, Link and Max for Live.

*Who made it, and its status.* Ableton is the maker. Even so, the listing labels the plugin experimental and says, "This is a prototype and not an official Ableton product."

*Developer tier.* The marketplace shows the plugin at the "Verified" developer tier. A verified plugin is one that comes from a developer whose identity Anthropic has verified. The tier appears alongside the experimental label and does not replace it.

*Privacy.* The listing states that all searches run locally on the user's machine. It adds that the tool makes no network requests or API calls beyond what Claude makes itself.

*Changes in v0.8.1.* The listing names four items as new in version 0.8.1:

- Official release notes can be searched for any product.
- Knowledge base results are more accurate and have clearer article titles.
- Answers are better.
- Video tutorial search is better.

These privacy and version statements are the listing's own description of the plugin.